The Parameter Flexibility Matrix is Phase 6 of the Parameter Fixation Strategy reference in Anthropic's bio-research plugin. It has six rows: system, question, tool, application, timeline and resources. For each, the scientist records whether it is currently fixed (must stay) or floating (could change), which it should be, and whether it could float if a problem arises, answered Yes, No or Maybe. The flexibility score is the count of Yes and Maybe answers. The reference's risk assessment states: "If <3 can float, you're brittle".